# Worked Example: Parsing `.claude/my-plugin.local.md`

The plugin-settings skill in Anthropic's plugin-dev toolkit gives this sample state file for a Claude Code plugin:

```markdown
---
enabled: true
strict_mode: false
max_retries: 3
notification_level: info
coordinator_session: team-leader
---

# Plugin Configuration

This plugin is configured for standard validation mode.
Contact @team-lead with questions.
```

The five lines between the `---` markers are YAML frontmatter, the part meant for structured configuration. The text below the second marker is the markdown body, meant for prompts or additional context. This sample has boolean, numeric and string fields. The skill's basic template also includes a list, `list_setting: ["item1", "item2"]`, alongside `enabled: true` and `numeric_setting: 42`.

A bash script first isolates the frontmatter, then reads a boolean and a number:

```bash
FILE=".claude/my-plugin.local.md"
FRONTMATTER=$(sed -n '/^---$/,/^---$/{ /^---$/d; p; }' "$FILE")

ENABLED=$(echo "$FRONTMATTER" | grep '^enabled:' | sed 's/enabled: *//')
MAX=$(echo "$FRONTMATTER" | grep '^max_retries:' | sed 's/max_retries: *//')
```

For booleans and numbers, the skill's technique needs only `grep` and one `sed`, with no step for removing quotes. `ENABLED` becomes `true`, so the string comparison `[[ "$ENABLED" == "true" ]]` succeeds. `MAX` becomes `3`, so a numeric test of the form `[[ $MAX -gt 100 ]]` fails.

The body comes from a separate command:

```bash
BODY=$(awk '/^---$/{i++; next} i>=2' "$FILE")
```

`BODY` now holds everything after the second `---`, which here is the "Plugin Configuration" heading and the two sentences under it. This sample uses the body for notes. The skill says that a body can equally carry task descriptions, additional instructions, documentation, or prompts to feed back to Claude.